**Why a local session turn can come back empty in the Compliance API**

Anthropic's Compliance API returns the transcript of one local session through GET `/v1/compliance/apps/sessions/local/{local_session_id}/messages`. Each message has a `provenance` field describing where its content came from. When `provenance.type` is `content_unavailable`, the `content` array is empty and a `reason` string explains why. Six values are documented: `not_captured`, `client_aborted`, `cmek_key_revoked`, `retention_elapsed`, `oversize` and `not_yet_available`. Callers should tolerate values outside this list.

Four of the reasons each point to a distinct cause.

`client_aborted` concerns how the request ended. The client closed the connection or cancelled the request before the response completed, so the response for that turn was not captured. Only assistant-role turns carry this reason. Any partial output that had already streamed to the client is left out of the transcript.

`cmek_key_revoked` concerns encryption. The content is encrypted under the organization's customer-managed key, and that key is unavailable.

`retention_elapsed` concerns age. The content lies past the organization's retention boundary. This reason appears on the placeholder message that stands in for every turn before the boundary, so a single such message can represent many turns.

`oversize` concerns volume. The server truncates individual content blocks, and a message that still exceeds the per-message size bound after that per-block truncation is reported with this reason instead of its content.

The remaining two reasons concern capture and storage. `not_captured` says that the content was not captured for compliance retrieval, and `not_yet_available` applies to a turn recorded less than about four hours ago whose content storage did not return.